**Our services are in several languages. Which SDK namespace should each call to get `enforcement_status` and `enforcement_actions` on Claude Platform user profiles?**

Use the non-beta namespace everywhere. Some releases of the beta namespace add a user profiles beta to the `anthropic-beta` header on their own, and `user-profiles-2026-09-04` or any earlier user profiles beta drops both fields, which report Anthropic's open restrictions and bans.

| Anthropic SDK or tool | Call | Instead of |
| --- | --- | --- |
| Python | `client.user_profiles` | `client.beta.user_profiles` |
| TypeScript | `client.userProfiles` | `client.beta.userProfiles` |
| C#, Go | `client.UserProfiles` | `client.Beta.UserProfiles` |
| Java | `client.userProfiles()` | `client.beta().userProfiles()` |
| PHP | `$client->userProfiles` | `$client->beta->userProfiles` |
| Rust | `client.user_profiles()` | `client.beta().user_profiles()` |
| CLI | `ant user-profiles` | `ant beta:user-profiles` |